# How to add an instruction mid-session: Messages API or Managed Agents

Claude Platform offers two ways to give Claude a new system-level instruction after a conversation has begun. These steps show which one a deployment can use.

**1. Identify the product.** In the Messages API, append a `{"role": "system"}` message to `messages` where the instruction should begin to apply. In Managed Agents, send a `system.message` event, which governs that turn and every later one. The agent's own `system` field cannot change during a session.

**2. Confirm that the platform has that route.** Claude Platform on AWS supports both, and a model that qualifies for one qualifies for the other. Amazon Bedrock (bedrock-runtime), Claude Models on Google Cloud (Google managed) and Microsoft Foundry, under either Anthropic or Azure hosting, offer the feature through the Messages API alone.

**3. On bedrock-runtime, call InvokeModel.** Code built on Converse cannot use mid-conversation system messages.

**4. Place the message legally.** In the Messages API, a system message with content cannot come first. It must directly follow a `user` turn or an `assistant` turn ending in a server tool result, precede an `assistant` turn or end the array, and never split a `tool_use` block from its `tool_result`. Otherwise the request returns a 400 error.

**5. Know what happens to the data.** On `/v1/messages`, the feature is a request-shape capability, meaning a way of structuring the request. The message follows the standard inference path, and the server stores nothing after responding. It qualifies for zero data retention (ZDR), though restrictions apply to Covered Models.